**What a URI scheme says about an MCP resource**

Servers built on the Model Context Protocol (MCP) share context with clients as resources: files, database schemas, application-specific information. Every resource has a unique URI, and the scheme at the front of the URI indicates what kind of thing it names. Specification version 2026-07-28 standardizes `https://` for resources available on the web, `file://` for filesystem-like resources and `git://` for Git version control integration. These three are a common vocabulary and not a closed list. Implementations remain free to introduce additional, custom schemes.

The `file://` scheme is defined by behavior. A resource qualifies if it acts like part of a filesystem, whether or not it maps to an actual physical one. A URI such as `file:///project/README.md` may therefore name a real file on disk or an entry in a virtual tree that the server presents. One obligation attaches to the scheme: a server that serves `file://` resources MUST sanitize file paths so that directory traversal attacks are prevented.

Filesystems contain more than regular files, and the other entries often lack a standard MIME type. For these non-regular files, directories being the usual case, an MCP server MAY use an XDG MIME type. The value `inode/directory` marks a directory:

```json
{
  "uri": "file:///project/docs",
  "name": "docs",
  "title": "Documentation folder",
  "mimeType": "inode/directory"
}
```

The permission is optional, and `mimeType` is itself an optional field of a resource definition. A server whose purpose is to integrate Git version control has `git://` available as the standard scheme for its resources.